**Installing desktop extensions**

Desktop extensions install with one click through Claude Desktop. They are packages that run Model Context Protocol (MCP) servers locally on the user's machine, and they come with no dependencies to manage. A built-in Node.js runtime is included, and there is no cloud infrastructure to provision.